Anthropic's oncall-kit gives rough token anchors for budgeting Claude's standing work in `templates/routines.md`. A single triage is about 30–100k tokens, and page-severity triage with parallel fan-out can be several times that. The weekly handoff is about 50–150k, and a quiet week costs about one handoff. The optional weather status routine runs about 2–5k per full cycle and ~0.3k per early exit. The kit calls these figures order-of-magnitude and dependent on model and stack, and tells teams to measure during their pilot.